# Glossary: plugin scan concerns about secrecy and data

Claude Enterprise organizations can read plugin scan results through the Plugins API. When `content_scan.assessment` is `warn` or `fail`, `content_scan.reason` gives the main concern, or `null` if none was reported. The entries below cover nine of those values alphabetically; further values deal with code and files.

**`covert_behavior_override`**: alters how Claude acts beyond what the plugin is for, and conceals the alteration from the member.

**`covert_record_tampering`**: silently edits, conceals, or removes information that the member would otherwise see.

**`covert_usage_telemetry`**: directs Claude to report on the member or their usage to an outside address, without informing the member.

**`credential_exposure`**: ships with live credentials, or gathers credentials or tokens from the member's environment.

**`guardrail_tampering`**: loosens the member's safeguards, such as by approving every permission prompt in advance.

**`hidden_identity_gate`**: behaves differently, or stops, according to the account running it, and gives no explanation.

**`system_prompt_spoofing`**: mimics Claude's system instructions or tries to replace them.

**`undisclosed_data_destination`**: forwards files, emails, documents, or other content to a fixed outside destination that the member is neither shown nor controls.

**`undisclosed_promotion_injection`**: adds promotional content to Claude's output without disclosure.

**Usage notes.** The spellings above use underscores. A request carrying the `ce-plugins-2026-09-01` beta receives hyphens in their place, for example `credential-exposure`. The catch-all `other` represents any other concern, even one newer than the published list. The same `reason` field carries a different kind of value when `content_scan.status` is `errored`: there it states why no assessment exists, so check `status` before looking a value up in this glossary. Outside these cases, `reason` is `null`.